# Glossary: terms in Claude Tag API settings and channel errors

These entries apply to the Claude Tag API, which is in beta and available to Claude Enterprise organizations only.

**Error group.** Codes in `error.details.error_code` fall into groups tied to HTTP statuses. Access errors are `403`. Settings and channel errors are `400`, with one exception: `environment_not_found` is `404`.

**Unlisted code.** A code that has no published entry. Handle it according to its HTTP status.

**Braces.** In a published message, braces mark a part that varies, as in `adding {repositories, Plugins, credentials, or domains}`.

**Place.** A channel or a workspace. The word appears in "this place runs on a restricted runner pool".

**`settings.environment_id`.** The setting that names an environment or runner pool. If it names nothing that your organization can use there, the code is `environment_not_found`. Despite the `404`, the value to correct is this setting and not the ID in the path.

**Archived environment.** An environment that the setting can't name. The API answers `environment_archived`, and naming an active environment fixes it.

**Restricted runner pool.** A pool that an organization owner chooses or changes in claude.ai. A request that would put a place on such a pool returns `runner_pool_restricted`, and so does a request that would take a place off one.

**`enabled`.** The channel setting to turn off before a removal. While Claude is on in a Slack channel, removing that channel returns `slack_channel_enabled`. Set `enabled` to false on the channel, and then remove it. An organization under a restricted compliance configuration is the exception and can remove the channel with Claude still on.

**Inherited setting.** A value that a channel receives and doesn't set itself. An inherited setting that turns Claude on blocks removal just as the channel's own setting does.